A phrase such as "API redesign" might refer to a REST API v2 redesign or to internal SDK API changes. For queries open to several readings like this one, Claude is instructed to pause and put a single clarifying question to the user ahead of any search. The sample wording numbers each candidate meaning and closes with a "Something else?" option. This rule for ambiguous queries belongs to the search skill of the enterprise-search plugin, published by Anthropic in the anthropics/knowledge-work-plugins repository on GitHub.